Every Friday, a museum's membership officer downloads spreadsheets from Google Drive, digs through Gmail threads, and checks Google Calendar before assembling an update. She wants Claude to redesign the routine without building it around yet more manual exports.

MCP connections, which link Claude to outside tools, are the feature for this in Claude.ai. If a workflow involves pulling data from Google Drive, coordinating via Gmail, or checking Google Calendar, she should enable those MCP connections before working with Claude on solutions. The order matters: with the connections already on, Claude can design workflows that directly access her systems, and she avoids a design that requires manual file exports.

She enables the three connections first, then brings her completed workflow improvement template to Claude. For other software, the MCP directory shows the available connections for nonprofit tools.